Leadership at a telecom operator is worried that staff are abandoning Claude projects, because the monthly figure from an in-house adoption report keeps shrinking. The report's author calls one endpoint of the Claude Enterprise Analytics API.

There are two kinds of project, each with its own endpoint:

```
/v1/organizations/analytics/apps/chat/projects
/v1/organizations/analytics/projects
```

The first reports classic projects only, which bundle chats. The second reports the new projects experience, where a project is one ongoing conversation in which Claude coordinates related work and starts a thread for each task. Usage in the new experience is not counted in classic project figures, so those figures can drop as users start adopting it. No project ID appears on both endpoints, and covering all of the organization's project usage means calling both. Adding the second call will show whether the activity moved.